# Dynamic workflows in Claude Managed Agents

Some jobs are made of many separate pieces. A review of hundreds of documents is one example, and it is the case Anthropic cited on October 9, 2026, when it announced that Claude Managed Agents supports dynamic workflows. The feature was released in beta and is meant for large jobs of this kind.

A dynamic workflow begins with the agent writing a program. That program sends many agents out in phases, and it then merges what those agents bring back. The instructions for dividing and recombining the work therefore exist as code that the agent itself authored.

Execution is handled by the server. Once the program is written, the server runs it in the background, and this execution is called a workflow run.

Reporting happens through the session's event stream. Each workflow run reports there by means of events whose names follow the pattern `workflow_run.*`, where the asterisk stands for the remainder of the event name.

Three terms carry the idea:

- **Dynamic workflows** is the name of the Claude Managed Agents capability for taking on work that comes in many pieces.
- **The program** is what the agent writes to dispatch many agents in phases and merge their results.
- **A workflow run** is the server's background execution of that program, and it reports through `workflow_run.*` events.